# Troubleshooting Claude's Microsoft 365 connector

**Connecting shows "Your Microsoft Entra admin needs to grant consent for Microsoft 365."**
The connector hasn't been approved for your Microsoft organization. Ask a Microsoft Entra administrator to approve it in Microsoft Entra. Once the approval is in place, connect again.

**Your work or school account isn't ready to connect.**
Your organization sets up the connector before you can use it. Whatever your Claude plan, a Microsoft Entra Global Administrator has to approve it for the Microsoft organization. On Team and Enterprise plans there is a second task: an Owner or Primary Owner adds the connector in Claude.

**Claude can't read a Teams meeting transcript.**
First check the kind of account you connected, since transcripts need a work or school account. If you have one, the likely cause is Microsoft's default, which keeps apps from accessing Teams meeting transcripts. A Teams administrator has to allow transcript access before Claude can read them.

**Claude reads Teams discussions but won't post.**
With a work or school account, sending chat and channel messages is a write action, meaning an operation that changes something, and it works only when write actions are on for your organization. Two limits remain even then: Claude has no write access to Teams Calendar, where it can only review meeting information and read transcripts, and it can't change Teams settings or permissions.

**SharePoint, Teams, or some Outlook features are missing.**
This is expected with a personal Microsoft account, which Free, Pro, Max, and Ultra plans can connect. A personal connection excludes SharePoint, Teams, meeting transcripts, mail filters, automatic replies, shared mailboxes or calendars, and the ability to find times when other people are free.